**Q: My customers are a mix of clinics, restaurants and accounting firms. Where would the lead-finder skill in the Small Business plugin search for more businesses like them?**

Each of those falls under a different row of the industry table that Anthropic's lead-finder skill uses for web research when Apollo isn't connected. For healthcare, it lists state provider directories, practice association lists, and facility licensing records. For restaurants and retail, it lists health inspection databases, delivery platform listings, and mall and district directories. Professional services, the category that covers your accounting firms, is matched with bar and CPA association directories and industry award lists. These sit alongside the skill's general sources, such as chamber of commerce member lists.